A plugin ID starts with `plugin_`, and you need one to add a plugin to a Claude Tag Bundle, the object that loads plugins into Claude's Slack sessions. For a plugin your own organization published, list plugins with the Plugins API using the filter `owner_type=organization` and take the `id` of each result. Having the ID does not guarantee success: the Claude Tag API (beta, Claude Enterprise only) refuses any plugin that fails its conditions for adding plugins.